**Q: I own our company's Claude Enterprise account. How do I turn voice mode off for everyone?**

Contact Support. An Enterprise owner who wants Claude voice mode disabled for the organization needs to reach out to Support with that request. The page on getting support is at https://support.claude.com/en/articles/9015913-how-to-get-support.

For context on what is being disabled: voice mode is the beta feature for complete spoken conversations, in which a person talks to Claude and hears its responses. It is available to all plans, Enterprise included, on Claude Mobile (iOS and Android), Claude Desktop, and the web.